**Is the managed settings page for Claude Code limited to a few toggles, or can I put real configuration in it, like hooks and env vars?**

It takes full configuration. Server-managed settings, which Owners on Claude for Teams and Claude for Enterprise plans define in the claude.ai console, are entered as JSON. They support all the settings available in Claude Code's `settings.json`, with one exception: a short list of settings is restricted to OS-level policy delivery and isn't supported this way.

Hooks and environment variables are included. So are managed-only settings such as this one, which limits which permission rules from developers' own settings apply:

```json
{
  "allowManagedPermissionRulesOnly": true
}
```